**Q: We've got a Zoom App that people open again and again, and I'd hate to show them the authorize popup each time. How does the Zoom plugin's example handle someone who's already signed in?**

It checks first. In the In-Client OAuth example from the partner-built Zoom plugin in Anthropic's knowledge-work-plugins repository, the frontend calls `/api/auth/status` after configuring the SDK and before any authorization step. If the response says the user is authorized, it shows the app and returns without authorizing again. The backend counts a user as authorized only when session tokens exist and their `expires_at` is later than `Date.now()`:

```javascript
router.get('/api/auth/status', (req, res) => {
  const tokens = req.session.tokens;
  const authorized = tokens && tokens.expires_at > Date.now();
  res.json({ authorized });
});
```

A user with no tokens, or with expired ones, continues to the authorization flow.